An engineering director faces a rebuild of an aging internal system and wants an example of another company that took on similar work with an AI model. IDC, the technology intelligence firm, is one. According to Anthropic's October 28, 2026 article, engineering was the first IDC team to adopt Claude, and the rest of the company followed. IDC's engineers rebuilt the internal data repository its analysts use for research in three weeks, against an estimate of three months. The director also cares about quality, and the article addresses it: since IDC's engineers began using Claude Code for testing, bugs in the code they ship had come down significantly. The article gives no number for that reduction.